Switching an iOS or macOS app to a model with a 30-day data retention requirement is a reason to check the app's App Store privacy details. That situation became possible on January 5, 2027, when apps using App Attest were first able to call two new options, both subject to the retention requirement: Claude Fable models and Claude Opus 5.6.